An outside reviewer finishes reading a memo with eighteen issues and asks what happens next and whether there is an easier way to scan them. The diligence-issue-extraction skill in Anthropic's claude-for-legal corporate-legal plugin ends its output with a next-steps decision tree, and the lawyer picks the branch. Its five default branches are draft the X, escalate, get more facts, watch and wait, and something else. They are a starting point to customize to what the skill just produced, not a lock-in. If the extraction surfaced more than about 10 issues, or whenever the user asks, the skill also offers a dashboard. It has counts by severity, counts by house category, and a sortable grid of issues with materiality, category and virtual data room (VDR) source. Eighteen issues would trigger that offer.